A university lecturer in Melbourne could not travel to Japan and hoped to gather his students around a screen to watch Anthropic's June talks for independent developers as they happened.

Live viewing was not on offer. Anthropic said that Code with Claude: Extended, whose Tokyo edition was scheduled for 11 June 2026, would not be livestreamed. It also said that sessions would be recorded and made publicly available after the event. The workable plan for the lecturer was to schedule his class viewing for later and use the recordings once they were published. Following the day in real time meant being there in person, which was free, although space was limited and invites were made to existing applicants for Code with Claude.